The product lead for a travel booking app has a modest set of training examples in one language. She needs more rows, versions for other markets, and a way to hand the finished data to a colleague.

With the Adaption plugin from the Claude marketplace, she can ask Claude for each of these in conversation. The plugin augments a dataset with synthetic rows, meaning generated ones, which can be domain rows or general rows. It translates and localizes rows for other languages and countries. It combines datasets, provided that they are compatible, and it supplies export links.

The plugin's tools for these jobs include `augment_dataset`, `translate_dataset`, `localize_dataset`, `combine_datasets` and `get_dataset_export_links`. Augmentation, translation and localization spend credits, and each supports an estimate mode that lets Claude show the cost before the work launches.